While wiring backups into a crime-novel plotting tool, a developer gives each backup model its own `system` prompt and gets a 400 error back.

The tool uses a `fallbacks` list from server-side fallback, a beta Claude API feature (header `server-side-fallback-2026-07-01`) that retries safety-classifier refusals. An entry accepts just five keys: `model`, `max_tokens`, `thinking`, `output_config`, and `speed`. Anything else, including `system`, is a 400 error.

```json
{
  "fallbacks": [
    { "model": "<first permitted model>", "max_tokens": 2000 },
    { "model": "<second permitted model>" }
  ]
}
```

The list holds one to three entries, and other lengths return a 400 error. Entries run in order and get a single attempt each. Every entry must be among the requested model's permitted fallback models, and after aliases resolve, it can't match the requested model or another entry.